The "Sign out everywhere" option (beta) on Claude Team and Enterprise plans sits in the member list. Go to Organization settings > Members, click the three-dot "..." menu to the right of the member, and select "Sign out everywhere" to end that person's sessions. Three restrictions apply. You can't use it on yourself, you can't use it on the Primary Owner, and a member who holds the Owner role can only be signed out by another Owner.